**New to this. With the Menti plugin for Claude, do I just say what I want to ask people and it makes the slides?**

Yes, that is how Mentimeter describes it. In the Claude marketplace listing for Menti, Mentimeter's presentation plugin, the instruction is to describe what you want to ask your audience, and Menti then creates the right interactive slides for those questions. The listing claims you can turn an idea for your next meeting into a Menti "in seconds". It names town halls, workshops, lectures and classes as the kinds of settings the plugin is meant for.